The founders of a podcast-transcript search startup haven't settled on a cloud provider yet. Their engineer wants to write the refusal-retry code now, with discounted re-caching, and avoid redoing the header logic after the decision.

Fallback credit is the beta Messages API feature for this: a retry on another model that sends the refusal's `fallback_credit_token` is billed as if the conversation had been on that model from the start. The beta header `fallback-credit-2026-07-01` is valid for it on the Claude API, Claude Platform on AWS, Microsoft Foundry, Amazon Bedrock, Amazon Bedrock (bedrock-runtime), and Claude Models on Google Cloud in both Anthropic-managed and Google-managed forms. The engineer sends it on the first request and again on the retry.

The header carries over, but the supported models don't: Claude Opus 5.6 is listed on Amazon Bedrock (bedrock-runtime), for example, and absent from the Amazon Bedrock list.